**Silent changes after a Claude Code upgrade**

A new Claude Code release can pass an administrator's test against the organization's LLM gateway with no `400` errors and still behave differently for developers. The gateway only forwards requests to a model provider, while some version-dependent changes raise no error at all. An administrator can hold each of them steady across upgrades with a matching setting. They fall into three areas: the feature-flag defaults, the model capability assumptions applied to unrecognized model IDs, and the default model together with aliases such as `opus` and `sonnet`.